**Non-zero exit codes from async hooks**

An async hook (`"async": true`) in Claude Code that exits with a non-zero code produces a notice and a line of its stderr in the terminal on the next turn. Exit code 2 without `asyncRewake` gives a notice such as `Stop hook reported a problem`, and on some events, such as `PreToolUse`, `PostToolUse`, and `Stop`, Claude Code also sends the stderr to Claude. Any other non-zero code gives a notice such as `Stop hook failed`.